An administrator at a publishing company noticed a stalled pull request. It didn't come from a fork, but the person who opened it, a freelance developer, had no write access to the repository. The administrator had believed that only forks got extra scrutiny.

Claude Approvals, the GitHub check that follows the repository's policy file, applies the same requirement in both cases. Outside observe mode, if a rule covers a changed file, a pull request opened by a person without write access can pass the check only after a maintainer other than the opener approves. Maintainer means someone with write access. In observe mode, the title starts with **(observe mode)** and this wait doesn't apply.

The administrator asks a staff engineer with write access to review the change and approve it. A comment whose only text is `@claude approve` can count as that approval of the latest commit.